The 118 API routes of Claude Models on Google Cloud (Anthropic managed) are covered by 74 IAM permissions, because one permission can authorize several routes, and an organization might find that some of those routes are unavailable to it. Read-only access comes from the permissions ending in `get` or `list`. Each `claude.googleapis.com` permission pairs a resource with a verb, as `messages.create` does, which gives the short form `resource.verb`.